Players of a chess-coaching site want to watch Claude's post-game commentary appear line by line, and the site also needs the whole commentary afterward to attach to the game record. The Rust backend currently pushes each fragment into a `String` and has no complete message object at the end.

The Anthropic Rust SDK, which is in beta, can stream and assemble at once. `client.messages().create_stream(params)` returns events as the Claude API sends them. Placing `accumulate()` ahead of the `.await` tells the SDK to build the full message from those events too, and `final_message()` returns it:

```rust
let mut stream = client.messages().create_stream(params).accumulate().await?;
while let Some(event) = stream.try_next().await? {
    if let Some(text) = event.text_delta() {
        print!("{text}");
    }
}
let commentary = stream.final_message().await?;
```

The homemade buffer can be deleted. Since the SDK is pre-1.0, minor releases can include breaking changes.